Amara is a junior developer who learns most when a reviewer explains why something is wrong. Her previous tooling repeated the same warning many times, mixed trivial notes with serious ones, and said nothing at all on a clean change, so she couldn't tell whether it had run.

Code Review for Claude Code handles GitHub pull requests differently. It deduplicates its findings, ranks them by severity, and posts them as inline comments on the specific lines where issues were found. Each finding has a collapsible extended reasoning section; Amara can expand it to see why Claude flagged the issue and how it verified the problem. When no issues are found, Claude posts a short confirmation comment on the pull request. The feature is available on Team and Enterprise plans, except for organizations with zero data retention enabled.